"Agents and workflows" is the section of the Claude Academy course "Claude on Google Cloud" devoted to architecture patterns for autonomous AI systems. It covers parallel execution (also called parallelization), operation chaining, conditional routing and effective debugging strategies. Learners design agent-based workflows for complex AI systems using the parallelization, chaining and routing patterns.